A calendar reminder tells Ingrid, the systems administrator at a furniture manufacturer, that the signing certificate in the company's login service gets replaced next month. She is listing every connected application that needs attention and isn't sure whether Claude belongs on the list.

It does. For single sign-on (SSO) on Team plans, Enterprise plans and Claude Console organizations, the credential has to be updated in Claude or Console whenever it expires or is rotated at the Identity Provider. For SAML connections, that credential is the X.509 signing certificate. For OpenID Connect connections, it is the client secret.

Ingrid makes the update through "Manage SSO" in the **Authentication** section of the settings. She should do it before the expiry date: if **Require SSO** is on and the credential has already expired, no one in the organization can sign in to update it.